The head of guest services at a hotel booking site serves travelers who write in Portuguese, Japanese and German. They wait too long for replies, and she worries that an automated answer will sound nothing like her brand.

Anthropic's case study on Intercom addresses speed, language and voice for Fin, Intercom's Claude-powered AI support agent. It reports that Fin cut response times from 30 minutes to seconds. Fin delivers responses in over 45 languages for global customers, and it provides a customized tone of voice and answer length for each business.

Fergal Reid, VP of AI at Intercom, described the speed change this way: "Previously, someone might spend 30 minutes searching through help articles. With Fin powered by Claude, they get their answer instantly."